Kofi built a usage dashboard from a log that gained one line after each tool call that Claude made on his team's machines. In late November the daily counts fell, and the missing lines were all calls that had been refused.

His log came from a `PostToolUse` hook in Claude Code's managed settings, a hook that runs after a tool call. Claude Desktop v6.28899.2 (2026-11-19) changed these hooks to no longer run for tool calls refused before the tool started. As a result, logs that these hooks write lose those entries. The drop on Kofi's dashboard came from this change: on that version, a log written by a managed `PostToolUse` hook can't be used to count calls that were refused before the tool started.